Every piece of work at Daniel's agency is billed against a ticket, and titles must begin with a tag like `[TICKET-123]`. Tasks that Claude Code creates often lack the tag, which leaves him matching them to tickets afterward.

A `TaskCreated` command hook can enforce the format. Claude Code runs this shell script when a task is being created via the `TaskCreate` tool and sends the event's JSON on stdin:

```bash
#!/bin/bash
INPUT=$(cat)
TASK_SUBJECT=$(echo "$INPUT" | jq -r '.task_subject')

if [[ ! "$TASK_SUBJECT" =~ ^\[TICKET-[0-9]+\] ]]; then
  echo "Task subject must start with a ticket number, e.g. '[TICKET-123] Add feature'" >&2
  exit 2
fi

exit 0
```

The script pulls the title from `task_subject` with `jq` and tests it against the pattern. On a mismatch, `exit 2` blocks the creation: Claude Code deletes the task and returns the stderr text to Claude as the tool's error. A matching title reaches `exit 0`.